**Check files** and the other file settings of Inference hooks (file checks are in beta) aren't available to organizations on a HIPAA-ready Enterprise plan or to a few other organization types; the settings don't show for them. Those organizations also can't turn off **Check prompts and tool calls**, the switch that sends each prompt to the AI security server. An organization that moves to the HIPAA-ready Enterprise plan loses its file checks, and the settings page gives no notice.